# Troubleshooting: errors from Set Plugin Installation Setting (Claude Plugins API)

This entry covers failures of `POST /v1/organizations/plugins/{plugin_id}/installation_settings/{target}`, the Claude API call that writes a Plugin's installation setting for an organization or for one RBAC Group.

**Check first: is the organization eligible?** Only Claude Enterprise organizations have the Plugins API. A Claude Platform (Claude Console) organization has no access to it. An organization with HIPAA readiness enabled has no access either.

**The call returns 404 for a Plugin that exists.** Look at who owns the Plugin. Installation settings belong to organization-owned Plugins. A member-owned Plugin has shares instead, so this path answers 404 for it.

**Some calls return 503 during a batch of changes.** The server processes writes that arrive at the same time for the same Plugin one after another, and it can answer some of them with `503` without applying them. Such a response includes the header `x-should-retry: true`. Repeating the write is safe: pause for a second or two and send it again. To prevent the problem, send each Plugin's installation-setting writes one at a time.

**The call returns 403 with an error code.** The endpoint has one error code of its own, `sandbox_egress_restricted`, which comes with HTTP status 403. Read it from `error.details.error_code` in the response body.

**Any other status.** The general HTTP errors that apply to every method of the Claude API can also come back from this endpoint, so a client should handle those in addition to the cases above.